**Why a batch item with edited history doesn't come back `errored`**

A Message Batches API item can avoid failing even though its history was edited after its thinking blocks were generated. By default, Claude's batch processing removes the blocks that fail the history-editing check, and on some models it can pass them through. This concerns models that have the check, including Claude Fable 5.2 and Claude Sonnet 5.6. To have such items marked `errored`, the request must opt in, and only one value does so:

```
thinking.block_binding.prefix_mismatch_behavior: "error"
```

That field requires the beta `thinking-binding-controls-2026-08-01`.